Creating a new key, adding a scope, changing a setting, or trying another session ID will not help when the Claude Compliance API's local session endpoints are unavailable to a parent organization. During such a period, which may pass, even the endpoint that lists local sessions (sessions run on users' machines) responds with a 404. The text of that response is `Local sessions are not available.`